**Deployment, key and RBAC preflight in `cma-dispatcher`**

Three `cma-dispatcher` preflight checks concern the dispatcher itself rather than the CMA sandbox pods it provisions. Its Kubernetes Deployment must have `replicas: 1` and strategy `Recreate`. A `work/stats` call must succeed with the environment key. Its ServiceAccount must be allowed every RBAC verb the binary needs, which is checked with SubjectAccessReviews. On the claim path the ServiceAccount must also be able to create TokenReviews, which the dispatcher uses to verify pod tokens; the direct path drops that requirement.